**Q: How many workers does NDWA want using Ask Aya, and by when?**

The stated goal was 10% of the 2.2 million domestic workers in the U.S., within 36 months of the conversation in which it was described. Alistair Stephenson, Chief Strategy and Impact Officer of the National Domestic Workers Alliance (NDWA), gave the target in a Q&A with Anthropic, saying the organization's immediate focus was growing toward bringing that share of workers into Ask Aya "in the next 36 months." It was a goal, not a reported result. Ask Aya is NDWA's AI support tool, built on Claude, for nannies, house cleaners, and home care workers.